"Migrating the Messages API from Python to Rust" is an Anthropic feature that introduces the engineers behind a change of programming language in a central Claude service. The service in question handles every Claude Messages API request, and it was migrated from Python to Rust. In the feature, Arvin Aminpour and Bharat Mediratta discuss how they directed Claude through the rewrite, which Anthropic describes as large scale.